**How to open a company's most recent filing with `edgartools`**

These steps follow the `edgartools-sec-data` skill from the Research Desk workshop in anthropics/cwc-workshops, which reads SEC EDGAR data through the `edgartools` Python package.

1. **Identify yourself.** Automated requests to the SEC need a contact identity. Call `set_identity` before any other call in each session, or export `EDGAR_IDENTITY` before starting Python.

2. **Look up the company.** `Company` accepts a ticker or a CIK and exposes `name`, `cik` and `industry`.

3. **Fetch both candidate filings.** `get_filings(form=...)` lists the filings of one form, and `.latest()` returns the newest of them. Other forms, including "8-K" and "DEF 14A", are requested the same way.

```python
from edgar import set_identity
set_identity("Research Desk workshop attendee@example.com")

from edgar import Company

company = Company("NVDA")
latest_10k = company.get_filings(form="10-K").latest()
latest_10q = company.get_filings(form="10-Q").latest()

latest_10k.form, latest_10k.filing_date, latest_10k.accession_no
```

4. **Choose between them.** A request for "the most recent filing" means whichever of the latest 10-K and the latest 10-Q is more recent. Foreign private issuers file a 20-F in place of a 10-K.

5. **Open the sections.** Calling `obj()` on a 10-K or 10-Q yields a rich object holding sections and financials. A 10-K is indexed by item number, whereas a 10-Q uses Part/Item naming.

```python
filing = latest_10k
tenk = filing.obj()

risk_factors = tenk["Item 1A"]      # Risk Factors text
mda = tenk["Item 7"]                # Management's Discussion & Analysis
business = tenk["Item 1"]

text = filing.text()
```

6. **Extract what the reply needs.** `filing.text()` supplies the whole filing as plain text for searching. Sections are long, so pull out the relevant parts instead of pasting an entire section into a reply.